**Q: New to Claude Code here. When it throws a network or connection error, does that mean the API is down?**

Usually the cause is closer to you. Most of Claude Code's network and connection errors mean one of two things: a request from Claude Code failed to reach its destination, or something sitting between Claude Code and the API altered the response on its way back.

These problems usually originate in your local network, your proxy, or your firewall, or in the cloud environment's network policy. A few errors in this group can also have a local cause, such as a failed archive write, so read the specific message before deciding where to look.